Crossing a token threshold is not enough to request a summary in Anthropic's Python example for the Claude API. The loop also requires that more turns remain (`turn < len(QUESTIONS)`) and that no earlier summary request is outstanding (`pending is None`). It measures size by adding `response.usage.output_tokens` to `response.usage.input_tokens`, since the latest reply travels with the following request. Do not copy the example's 2000 into production: that figure is small on purpose, and `COMPACT_AT_TOKENS` belongs near the application's real input budget. Together these checks launch background compaction, a Claude Platform beta.